Briefing Claude Code on a project, keeping its context under control, and capturing a team's standards and best practices each have their own mechanism. The briefing goes in claude.md, context is handled with `/init` and `/clear`, and standards are encoded in skills, plugins and sub-agents. Anthropic explains all three in its on-demand webinar "Claude Code: Foundations".